**Packages `anthropic` and `toolrunner` in Go**

`anthropic` is the package name behind the import path `github.com/anthropics/anthropic-sdk-go/v2`, the Anthropic Go SDK. Types such as `anthropic.BetaTool` and `anthropic.BetaToolRunnerParams` come from it. `toolrunner` sits one level below, at `github.com/anthropics/anthropic-sdk-go/v2/toolrunner`, and supplies `toolrunner.NewBetaToolFromJSONSchema` for defining tools. Code that uses the Claude tool runner, a beta feature that runs tool use loops automatically, imports both.

```go
import (
    "github.com/anthropics/anthropic-sdk-go/v2"
    "github.com/anthropics/anthropic-sdk-go/v2/toolrunner"
)
```